Public interest groups building access-to-justice artifacts, which are interactive tools used in Claude, and legal education programs teaching future lawyers to build with Claude were both receiving Anthropic funding, the company said on October 28, 2026. According to Anthropic, the access-to-justice effort extends an existing program that runs 12 months, backs up to 10 innovators widening access to justice, and is run with Microsoft and the Oxford Institute of Technology and Justice: the Oxford Justice Innovators Programme.